**AI Fluency for Scientists (beta)**

"AI Fluency for Scientists (beta)" is a Claude Academy course that teaches how to approach scientific work in an AI-fluent way. It has 40 lessons, runs 3 hours and offers no completion badge. The intended learners are working scientists in the life sciences, whether bench, computational or clinical, and no AI experience is needed. Each lesson takes 2 to 7 minutes, and most lessons are hands-on exercises in Claude.